Dreaming is a feature of Claude Managed Agents that Anthropic announced in the Claude changelog on May 6, 2026. The entry carried a Beta label, was filed under Memory and applied to API accounts. It described dreaming as available in research preview and said that it lets developers build agents that improve themselves by learning from their past sessions.